"Identity grain", in the alts-brief skill of Anthropic's Claude for Financial Advisors plugin, is the level of entity the advisor names: a household, or something below it such as an IRA, a trust, a single person or one named account. The skill tells Claude to take that grain literally. "The Harrington IRA" or "the Whitmore Trust" means that entity and not the whole household. Claude is told not to silently widen a named account up to its household, and not to narrow a household down to one account.